A research engineer, Daniel, compares several Claude models on translation quality. His lab machines run different old versions of the same Python library, and he wants one minimum version that knows every model on his list.

The Anthropic Python SDK added support for these models in the following releases:

| Model ID | SDK version | Date |
|---|---|---|
| `claude-opus-4-7` | 0.96.0 | 2026-04-16 |
| `claude-opus-4-8` | 0.105.0 | 2026-05-28 |
| `claude-mythos-5` | 0.108.0 | 2026-06-09 |
| `claude-fable-5` | 0.108.0 | 2026-06-09 |
| `claude-sonnet-5` | 0.114.0 | 2026-06-30 |
| `claude-opus-5` | 0.120.0 | 2026-07-24 |

Daniel picks the latest row that he needs. A comparison that includes `claude-opus-5` calls for version 0.120.0 or later, which also postdates all the other additions. A machine that only tests `claude-sonnet-5` and `claude-opus-4-8` is covered from 0.114.0.